**Finding out what is already scheduled in a channel**

Before creating a new scheduled post in a channel, check what is already set up there. A simple question gets the answer: ask which routines the channel has, and a list comes back. Naming a particular routine is also the way to stop it. These are the means of managing standing work in Claude Tag, where a routine is a task run on a schedule, like a weekly chart.